The new Claude look came to third-party (3P) deployments of Claude Desktop in v4.16336.0 (2026-11-03), with new colors, icons and type. The update also changed how Cowork and Chat present work in progress: Claude's steps and progress notes were placed behind one status row, which opens with a click.